Reading logs from his travel-booking agent, Jonas finds plans and notes written between tool calls. Customers never see them, yet they wait while the text is generated.

A "no commentary" instruction in the system prompt tells a Claude API agent not to narrate between tool calls. The Claude Cookbook on latency optimization (November 2, 2026) used this wording:

```text
Write no text outside your tool calls: no plans, notes, summaries or explanations. Nobody reads that text, and the customer waits while you write it.
```

The cookbook followed it with a sentence about filling in one tool's arguments. In its test with Opus 5.5 at medium effort, median and 90th-percentile latency did not change significantly, because that model wrote about the same amount either way. Jonas can still test it, checking accuracy on each model he runs, since commentary can help keep a model on track on long-horizon tasks.